**Q: Quick check: the Zoom Windows Meeting SDK names its feature headers predictably, so the chat one would be `meeting_chat_interface.h`?**

Yes, that is the chat header's name. Feature headers follow the pattern `meeting_[feature]_interface.h`, which also gives `meeting_audio_interface.h` for audio. They are located in `SDK/x64/h/meeting_service_components/`, according to the SDK architecture guide in the Zoom plugin of anthropics/knowledge-work-plugins.

Finding this file is the first step of the guide's recipe for implementing any feature, because the header declares the interfaces you will work with. In code, the guide includes the audio header like this:

```cpp
#include <meeting_service_components/meeting_audio_interface.h>
```

Its full path is `SDK/x64/h/meeting_service_components/meeting_audio_interface.h`.